Release day at a developer tools company stalls on a single pipeline step. That step asks Claude Fable 5 to read the repository, rebuild the sample apps, and confirm that they work, and every later step waits until the answer arrives.

The job combines the three activities that make Claude Fable 5's turns especially long on hard tasks at higher effort settings: gathering context, building, and self-verifying. Such a request can take many minutes, and an autonomous run can go on for hours.

The part to reconsider is the harness, meaning the code that launches and supervises the model's run. Instead of blocking until the run ends, it can check on the run asynchronously. A scheduled job is one way to do so: the pipeline starts the work and moves on, and the job looks in on the run at intervals.